**Cached endpoints and credentials that stay inactive at Claude Code startup**

An administrator who sets an API endpoint or credential through server-managed settings, the organization policy that Teams and Enterprise clients fetch from Anthropic, may see it take no effect at launch. Claude Code holds such cached `env` values back until the session's fetch confirms the payload, so they cannot redirect or re-authenticate that fetch. Held credentials include `ANTHROPIC_API_KEY`, `ANTHROPIC_AUTH_TOKEN` and `CLAUDE_CODE_OAUTH_TOKEN`. Held routing values include `ANTHROPIC_BASE_URL`, `ANTHROPIC_BEDROCK_BASE_URL`, `CLAUDE_CODE_USE_BEDROCK` and `CLAUDE_CODE_USE_VERTEX`. The configuration-directory selector `CLAUDE_CONFIG_DIR` waits as well.